A thinking-and-tools agent on the Claude API is built from three pieces. The first is a request that sets both `thinking` and `tools`. The second is a loop that executes every tool Claude calls and returns the result. The third is a `messages` history in which each assistant response is stored whole, thinking blocks included. In the Python SDK, where `get_record` is the tool definition, the first and third pieces look like this:

```python
response = client.messages.create(
    model="claude-opus-5-6",
    max_tokens=16000,
    thinking={"type": "adaptive", "display": "summarized"},
    tools=[get_record],
    messages=messages,
)
messages.append({"role": "assistant", "content": response.content})
```